**Three values that locate a key in Azure Key Vault**

Claude Platform needs three values to register an existing Azure Key Vault key for customer-managed encryption (CMEK): the URI of the vault, the name of the key, and the tenant ID of the vault. They map to `vault_uri`, `key_name`, and `tenant_id` in a `provider_config` whose `type` is `"azure"`. In the Python SDK, `client.organization.external_keys.create` sends them to the Admin API, authenticated by an `org:admin` access token.

```python
client = anthropic.Anthropic()

azure_config = {
    "type": "azure",
    "vault_uri": "https://<your-vault-name>.vault.azure.net/",
    "key_name": "<your-key-name>",
    "tenant_id": "<your-tenant-id>",
}
external_key = client.organization.external_keys.create(
    display_name="<friendly-name>", geo="us", provider_config=azure_config
)
```